**How to Write Section 9.4.4, Safety Analyses**

These steps follow FDA-Clinical-Protocol-Template.md, an asset of the clinical-trial-protocol skill in the anthropics/healthcare repository on GitHub. The template is a suggested format for NIH-funded Phase 2 and 3 trials under an FDA Investigational New Drug or Investigational Device Exemption application. AE stands for adverse event.

1. Describe how safety endpoints will be analyzed. The template's examples are summary statistics during treatment and/or change scores from baseline, such as shift tables.
2. Check whether the study evaluates a formal safety endpoint. If it does, include all of the factors required in Section 9.4.2, Analysis of the Primary Efficacy Endpoint(s).
3. State how AEs will be coded. The example given is the Medical Dictionary for Regulatory Activities (MedDRA).
4. State how AEs will be calculated. The sample wording is "each AE will be counted once only for a given participant".
5. Explain the presentation. One option is to show severity, frequency and relationship to the study intervention by System Organ Class (SOC) and preferred term groupings.
6. List what will be reported about each AE, such as start date, stop date, severity, relationship, expectedness, outcome and duration.
7. Plan a table or a listing for two groups of events: AEs that lead to premature discontinuation from the study intervention, and serious treatment-emergent AEs.
8. Compare the finished text with Section 8.2, Safety and Other Assessments, because the two should be consistent.

The skill's README warns that the protocols it generates are preliminary. They do not constitute official FDA or IRB determination or approval, and they do not substitute for review by a professional biostatistician.